A region, in Enterprise Frontier Safeguards (EFS, beta) for platforms on Claude models on Google Cloud (Google managed), is a group of endpoints. Each region that a platform uses needs its own Cloud Storage bucket for retained data, in a set location:

| Region | Endpoints covered | Bucket location |
| --- | --- | --- |
| `us` | US multi-region | `us-west3` |
| `eu` | EU multi-region | `europe-west4` |
| `global` | Global | `us-east4` |